**Raw httpx2.Client or the SDK's own class?**

*I know the Anthropic Python SDK accepts an `httpx2` client through `http_client`. Any reason not to just instantiate `httpx2.Client` myself? I have async code as well.*

There is one: the SDK comes with default HTTP configuration, such as timeouts and connection limits, and its own classes are how you make sure that configuration is preserved while you customize. Choose `DefaultHttpxClient` in place of `httpx2.Client` for synchronous code, and `DefaultAsyncHttpxClient` in place of `httpx2.AsyncClient` for async code.

A synchronous client that adds a proxy and keeps the SDK defaults looks like this:

```python
from anthropic import Anthropic, DefaultHttpxClient

client = Anthropic(
    http_client=DefaultHttpxClient(proxy="http://my.test.proxy.example.com"),
)
```

On the async side, the counterpart to reach for is `DefaultAsyncHttpxClient`.